**Blocking new user skills while keeping existing ones in Claude Desktop on 3P**

An organization running Claude Desktop on third-party (3P) may want to stop new skills from being added by users without breaking the skills that people already have. The desired result is that creating and uploading skills in the app is unavailable, that Claude makes no offer to create or update a skill, and that existing skills continue to function. The administrator gets this by changing the managed configuration key `skillCreationEnabled` from its default of `true` to `false`.